An office manager at a small firm tracks disputes but is not a lawyer. He wants to mark one as finished today.

The matter-close skill in the litigation-legal plugin of Anthropic's claude-for-legal repository treats closing as the consequential act, because the matter is archived and active tracking ends. It tells Claude to first read `## Who's using this` in the plugin's `CLAUDE.md`. If the role is Non-lawyer, Claude warns that closing ends active tracking, may affect any associated legal hold, and establishes the final record the company relies on. A hold is released separately with `/legal-hold --release` if appropriate. Claude then asks whether he has reviewed the closure with an attorney.

The skill forbids writing the close fields or appending the close entry without an explicit yes.